Delivery slips reach a flower wholesaler on paper, and the office scans each batch into a PDF. The developer of the ordering system wants to try pulling the words out of one scan from a terminal before writing any application code.

A single `ant` CLI call to the Claude Messages API does this. The `--message` flag takes a structured value whose `content` list has two blocks: a `document` block holding the PDF and a `text` block holding the instruction.

```bash
ant messages create \
  --model claude-opus-5-6 \
  --max-tokens 1024 \
  --message '{role: user, content: [
    {type: document, source: {type: base64, media_type: application/pdf, data: "@./scan.pdf"}},
    {type: text, text: "Extract the text from this scanned document."}
  ]}'
```

The quoted `"@./scan.pdf"` is a file reference. `ant` reads the file and, because it is binary, encodes it as base64 automatically, which matches the `type: base64` source.